When a custom role gives a Claude Enterprise member access to an administrative area like billing, the grant is all that is needed. There is no organization-wide switch to enable first, and the member's personal settings don't block it. Capabilities such as chat or Claude Code behave differently, since they pass through a four-level precedence chain. The grants exempt from that chain are called admin permissions.